The error ``a `tool_result` that holds a `tool_reference` block`` is what the Claude Messages API returns when an async tool call's running result or late result mixes `tool_reference` blocks with other content. A running result has `status: "running"`, and a late result follows an earlier result of the same call. For these results, this 400 takes the place of `cannot be mixed with other content`, and it also appears when a `tool_reference` block is the only block. To steer clear of the mixing error, give such a call one final result after the tool finishes, with no other blocks in it.